**Q: We deploy Claude Code on Amazon Bedrock. How do I decide when my developers move to a new model?**

Pin specific model versions with these environment variables:

- `ANTHROPIC_DEFAULT_FABLE_MODEL`
- `ANTHROPIC_DEFAULT_OPUS_MODEL`
- `ANTHROPIC_DEFAULT_SONNET_MODEL`
- `ANTHROPIC_DEFAULT_HAIKU_MODEL`

Pinning gives you control over when your users move to a new model. The recommendation covers Claude Code deployments through Amazon Bedrock, Google Cloud's Agent Platform, Microsoft Foundry, and Claude Platform on AWS.

If you leave the versions unpinned, model aliases resolve to Claude Code's built-in default for that provider. That default can lag the newest release, and it may not yet be enabled in your account.